To get a short list of AWS cost overruns, each traced to a cause and assigned to someone, tell Claude Cowork the baseline, the cutoff and the shape of the report in one request. Claude Academy's cloud cost anomaly use case suggests this wording:

```
Compare this month's AWS costs to the trailing three-month average by service and tag:team. Flag any line more than 20% over trend, trace each to the workload or change behind it, and write the cost-anomaly report with an owner and recommended action for every item. Put a one-line summary for the infra channel at the top.
```